**Q: Security review question. The Helm chart for Claude Enterprise MCP tunnels includes a NetworkPolicy, so other workloads in our cluster can't get to the MCP servers through the tunnel pods, correct?**

That holds only under one condition. The chart's NetworkPolicy blocks all ingress to the pods when the cluster's network plugin enforces NetworkPolicy, and not otherwise. Confirm that your plugin does.

The check matters because the tunnel stack's proxy (`mcp-proxy`) performs no authentication of whoever calls it. Any process with a network path to the proxy also has a path to the MCP servers that you route to. On a cluster whose plugin doesn't enforce the policy, you can't count on it to keep such a process away from the pods.